Someone asking Claude for an Excel workbook, a Word document, a PowerPoint deck, or a PDF can benefit from enhanced document creation without building anything. With code execution enabled, Claude automatically invokes the packaged instructions that fit the request. These folders of instructions, scripts, and resources are open to every user and are built and maintained by Anthropic, and they are known as Anthropic skills.